**Test plan for an Inference hooks AI security server**

Before release, exercise the server that gives Anthropic allow or deny verdicts for Inference hooks, a feature limited to Claude Enterprise organizations. Start from a frame (a request body) that the server already handles, and vary it.

**Tolerance tests.** This Python helper adds things that a later protocol revision might send; the added names are placeholders.

```python
import copy


def with_future_additions(frame: dict) -> dict:
    mutated = copy.deepcopy(frame)
    mutated["made_up_field"] = True
    mutated["metadata"] = {"made_up_key": "x"}
    mutated["actor"] = {"type": "made_up_kind"}
    return mutated
```

The mutated frame must still receive HTTP 200 and a verdict. The bare `actor` matters: `actor` is a union discriminated on `type`, only `"user"` is sent today, and a future kind may have no field besides `type`. Repeat the test with a label reduced to an unknown `type`, which is likewise the only field guaranteed on it. Add cases for a new `source.application` value, a content block of an unknown `type`, and a message with a `role` other than `user` or `assistant`. The server ignores each one and never rejects the request for it.

**Scanning test.** Put content that your rules deny under an unusual argument name in a tool's `input`. The server must catch it, because tool arguments aren't protocol fields to be skipped.

**Load test.** Enforcement adds the server's round trip to every governed request, so measure it at the organization's scale. Include tool call frames if **Validate tool calls** is on and uploads if file checks are on; both wait for verdicts even in shadow mode.

**Slow-link test.** Send a large file frame over a throttled connection. **File verdict timeout (ms)** accepts 1 to 10,000ms, defaults to 10,000ms, and counts the time spent sending the frame.